Anthropic's 2026 Agentic Coding Trends Report looks back at 2025 before making its predictions for the following year. According to the report, that was the year coding agents "moved from experimental tools to production systems that ship real features to real customers." The report, a guide on claude.com, then goes on to name eight trends that Anthropic predicts will define agentic coding in 2026.